**Can I re-apply the Terraform from a different directory to bring the roles back?**

*The engineer who provisioned our Enterprise Frontier Safeguards S3 bucket ran Terraform on her laptop. Anthropic's IAM roles have since been removed, and I only have a copy of the file.*

A new directory isn't the supported route. In EFS (beta), you restore the IAM roles of a Terraform-built, customer-owned Amazon S3 bucket by running the apply command from the header of the bucket's Terraform file again. Run it in the same folder as before, with the same region and the same values.

Ask your colleague for the original folder first. If you can't get it, contact your Anthropic account team at once. The aim is to get the roles back exactly as they were.